**Data Controls endpoints for Google-managed projects: one path, two methods**

The Data Controls endpoints for Google-managed projects belong to the Claude API's beta organization API. Both use the same path, and the HTTP method decides what happens:

```
GET  /v1/organizations/providers/google/projects/{project_number}/data_controls
POST /v1/organizations/providers/google/projects/{project_number}/data_controls
```

A GET request reads the data controls of a Google Cloud project, meaning its encryption keys and storage buckets for Claude on Google Cloud's Agent Platform. A POST request updates those controls.